**File size limits in classic Claude projects**

Classic projects in Claude set two size limits on project files. Each file can be up to 30MB, and the project as a whole can store up to 10GB of files. That 10GB total includes copies that Claude creates, such as thumbnails, not only the files you upload. These numbers hold for classic projects; the new version of projects has different limits.